# How to update per-request key headers for Claude API version 2026-10-21

The Python, TypeScript, Go, PHP and Ruby SDK releases that use Claude API version `2026-10-21` send your API key as `Authorization: Bearer <key>`. Search your code for requests that set or remove `X-Api-Key`, then sort each one by its purpose.

**1. It removed the header to keep the key off the request.** That removal no longer has this effect. Remove `Authorization` instead:

- Python: `extra_headers={"Authorization": omit}`
- Go: `option.WithHeaderDel("Authorization")`
- PHP: `'extraHeaders' => ['Authorization' => null]`, or remove the header in a middleware if the change applied to the whole client
- Ruby: `extra_headers: {"authorization" => nil}`

```go
// Before
client.Messages.New(ctx, params, option.WithHeaderDel("X-Api-Key"))

// After
client.Messages.New(ctx, params, option.WithHeaderDel("Authorization"))
```

**2. It set the header to use a different key for one call.** In Python, TypeScript, Go and PHP, this now sends two keys, the client's and yours. Override the credential this way:

- Python: `extra_headers={"Authorization": f"Bearer {other_key}"}`
- TypeScript, in the request options: ``headers: { Authorization: `Bearer ${otherKey}` }``
- Go: `option.WithAPIKey(otherKey)`
- PHP: set `Authorization` to `"Bearer {$otherKey}"`
- Ruby: set `"authorization"` to `"Bearer #{other_key}"`

**3. It removed the header so that only an authentication token went out.** Delete this code. Converting it as in step 1 would strip the token, since the token also rides in `Authorization`. A client now holds one credential, so confirm that it is the token. If your code passes no credential and both `ANTHROPIC_API_KEY` and `ANTHROPIC_AUTH_TOKEN` are set, the client chooses the key.